A recycling company's dashboard is meant to show a "no room left" banner, and the developer assumed that one error would signal it. Testing showed the banner firing for stored secrets but never for host rules.

The Claude Tag API, a beta restricted to Claude Enterprise organizations, reports the two ceilings of a Bundle separately, both with status `400`. Reaching the credential limit gives `credential_limit_exceeded`:

```text
the bundle holds as many credentials as it can
```

Reaching the domain limit gives `domain_limit_exceeded`, whose message calls domain entries (rules that allow or block hosts) Bundle Domains:

```text
the bundle holds as many Bundle Domains as it can
```

Because the status is identical, the dashboard should match both values of `error.details.error_code` and tell the user which kind of item is full.